**Getting Outlook ready for two weeks away**

Before a holiday, an accountant named Tomas clicks through Outlook's menus to write an away message, set a rule for invoices and rename an old color tag. He would prefer to describe all three changes to Claude.

Claude's Microsoft 365 connector has write tools for these mailbox settings, available when the organization enables write tools. Each requires `MailboxSettings.ReadWrite`:

- `outlook_set_vacation` sets the automatic-reply (out-of-office) message.
- `outlook_create_filter` creates an inbox rule, and `outlook_delete_filter` deletes one.
- `outlook_create_label` creates a category in the master list, `outlook_update_label` renames or recolors a category, and `outlook_delete_label` removes one from the list.

These label tools change the list of categories itself. Putting a category on a message is a separate job, done by tools such as `outlook_modify_labels`, which require `Mail.ReadWrite`.